ICE Data Services, the Claude marketplace plugin for analyzing U.S. fixed income trade and reference data, provides six tools. Its listing names them in this order: `ids_query_trades`, `ids_get_reference_data`, `ids_describe_concept`, `ids_get_schema`, `ids_classify_trade_size` and `ids_compute`. Every one of the six names begins with the prefix `ids_`. The plugin as a whole queries bond trades and looks up bond reference data.